"That environment or repo isn't configured for Claude Code. Check claude.ai/code and try again." is a Claude Tag session start error meaning that the scope's pinned environment isn't set up. A scope is a level such as a Slack channel or its workspace, and the pinned environment is the one chosen there for sessions to run on. Although the message mentions `claude.ai/code`, environments created there belong to an individual account and can't be picked for a scope. Create an organization-shared environment in admin settings and pin that one.